`figures/*.png` is one of the deliverables in the simulation brief of the Clinical Trial Forecast skill, which estimates the probability that a registered clinical trial meets its goal and lives in the anthropics/life-sciences repository. The brief sets four requirements for these PNG files. They are made with matplotlib, each figure shows one idea, the axis labels include units, and the titles state the takeaway.